Automation that manages Claude API organization resources through the Anthropic Terraform provider can use a federation profile, but an ordinary one won't do. A service account left at the default `developer` role lacks the authority, so its `organization_role` must be `admin`. The federation rule that points at this account needs organization-level reach too. Go to the Claude Console to create that rule, and give it the `org:admin` scope.